A developer at an asset manager has been asked to explain to the research team what happens between a request for a look ahead at a company's results and the finished page. The `earnings-preview` skill in Anthropic's anthropics/financial-services repository lays out a five-step workflow for Claude:

1. **Gather Context**: the company, quarter, consensus estimates, earnings date and prior call.
2. **Key Metrics Framework**: a "what to watch" list specific to the company.
3. **Scenario Analysis**: bull, base and bear cases with stock price implications.
4. **Catalyst Checklist**: the 3-5 things that will determine the stock's reaction.
5. **Output**: a one-page earnings preview.

The last step collects the earlier work, since the page includes the consensus table, the ranked metrics, the scenario table and the checklist. The skill belongs to the repository's `earnings-reviewer` agent plugin.